**I run a small shop and my information is scattered across my books, payments, CRM and email. Is there something in Claude that pulls it together, or do I have to prompt each step myself?**

The Claude for Small Business plugin is built for this. Once you install it and set it up in Claude, a short prompt can run a multi-step workflow across tools such as accounting, payments, CRM and your inbox. The plugin works through skills, which are sets of instructions Claude follows for a particular job. They include `/monday-brief` for a one-page weekly overview, `/close-month` for reconciling the books, `/plan-payroll` for a 30-day cash forecast with overdue-invoice reminders, and `/invoice-chase`.